Pending events, those whose index is past the latest published checkpoint of the beta Access Transparency transparency log, get different treatment from two `axt-verify` commands. `run` records such an event, verifies it on a later run, and fails it if coverage takes more than 24 hours. `events FILE` has no later run, so it waits up to a minute, then reports the event as not yet covered and exits with status `3`. Rerun it later. The same event uncovered on two runs at least a day apart is escalated like exit status `1`.